**One team here uses Claude Platform on AWS and another uses Claude Platform directly. Can both follow the same login steps to fetch records of Anthropic viewing their data?**

They can't, because authentication differs by platform. The records are Access Transparency's `anthropic_access` events, and both teams read them from the Compliance API Activity Feed.

The team on Claude Platform on AWS signs each request with its AWS credentials. No Compliance API key is involved there.

The team using Claude Platform directly follows the key-based route that applies outside Claude Platform on AWS: set up the Compliance API, then create either a Compliance Access Key or an Admin API key that can read the Activity Feed. For both teams, the Compliance API has to be on before the events can be read.